**Waiting for a server to warm up**

Beatriz has an agent that restarts a test database, pauses for a few minutes and then runs a health check. Commands that opened with a long pause used to be blocked, so she wrapped the wait in a helper script.

The Claude Agent SDK for TypeScript removed the need for that wrapper. Version 0.3.349 changed commands that start with a long `sleep` to run instead of being blocked. A command of this shape is an example:

```
sleep 300 && ./check-health.sh
```

The same change altered what happens at the time limit. These commands move to the background at their timeout instead of being stopped. Beatriz deletes her helper script and updates her cleanup logic, because on 0.3.349 or newer such a command can still be running in the background after its timeout.